**When a text document in a project cannot be fetched**

A publisher's archiving tool downloads the style guides that editors keep as text inside Claude projects. One download fails, and a later cleanup call for the same ID fails with slightly longer wording.

Both are the Compliance API's 404 `not_found_error` for a project document ID that does not exist or has been deleted. The document content and metadata endpoints return:

```text
No project document found with the provided id.
```

`DELETE /v1/compliance/apps/projects/documents/{document_id}` returns:

```text
No project document found with the provided id, or it has already been deleted.
```

This error covers text project documents, whose IDs look like `claude_proj_doc_...`. It does not apply to project files. The developer can handle both messages as one case and list the project's attachments to see whether the document is still there.